`org.apache.pdfbox:pdfbox` is the Java library for PDF text extraction in Anthropic's legal summarization examples, filling the role that `pypdf` has in Python. The remaining languages use these libraries to turn a PDF into text for Claude:

| Library | Language |
| --- | --- |
| `pdf-parse` | TypeScript |
| `PdfPig` | C# |
| `pdf-reader` | Ruby |
| `smalot/pdfparser` | PHP |
| `github.com/ledongthuc/pdf` | Go |
| `pdf-extract` | Rust |